A litigation support manager wants an AI assistant to work from the actual evidence in a case rather than from summaries someone typed in. The team's evidence sits in Everlaw, and he wonders whether another firm has joined the two.

Holland & Knight described doing so on Anthropic's Claude for legal teams page. The firm said it appreciates that Everlaw is working with Anthropic and offering access to its tool through an MCP, which refers to the open Model Context Protocol for bringing outside data into Claude. Holland & Knight said it was applying Claude's capabilities across many litigation workflows and saw significant potential in realizing them in the right context. In its words, "Everlaw allows us to bring the right evidence into the equation, unlocking additional power."